"We have used hardly any of this month's money, so why can't we send everything at once?" asks the manager of a recruiting firm whose tool summarizes résumés with the Claude API. Applications for a popular job have all arrived in the same hour.

The question mixes two limits that the Claude API enforces. A spend limit is the maximum monthly cost for API usage, so it measures money over a month. Rate limits are the maximum requests per minute (RPM) and tokens per minute (TPM), so they measure traffic over a minute. Room under the monthly cost cap says nothing about how much can be sent in a single minute.

The firm's developer checks each one on its own Claude Console page: `https://platform.claude.com/spending/spend-limits` for the monthly cost and `https://platform.claude.com/spending/rate-limits` for the per-minute figures. She then paces the résumé queue against RPM and TPM.